**Change request: retire the Claude admin key that holds `read:org_audit`**

**Summary.** Replace an Admin API key that has the `read:org_audit` scope with a new key that works across all organizations under our parent organization.

**Eligibility.** A new cross-organization key can be created only when the parent organization is enrolled in Centralized Management and includes a Claude Enterprise organization. Ours meets both conditions. Without them, we would have to create a key in each organization. The change has no forced deadline from access loss: existing keys from claude.ai or the Claude Console that work across all organizations keep that access.

**Where.** Keys under Centralized Management are created and deleted on admin.claude.com, on the API keys page under **Identity and access** (https://admin.claude.com/api-keys).

**Scopes to select in place of `read:org_audit`:**

- `read:compliance_activities`
- `read:compliance_user_data`
- `read:compliance_org_data`
- `read:rbac_groups`

**Additional keys.** Those four scopes leave one gap. Reading members, invites, or custom roles calls for a `read:members` key in each organization, and our program reads member lists, so these keys are part of the change.

**Assignee.** The role depends on the key's scopes. A parent organization admin can create or delete a key that has group scopes only, as can a parent organization owner. Compliance API scopes require a parent organization owner, so this task goes to an owner.

**Order of work.**

1. Create the four-scope key on admin.claude.com.
2. Create a `read:members` key in each organization.
3. Switch the program to the new keys and check that its calls succeed.
4. Delete the old key.